**A Ruby process that relies on a CLI sign-in should not expect a refresh**

Suppose a developer signs in from the terminal, starts a Ruby script that runs Claude Managed Agents sessions, and assumes the SDK will keep the sign-in current. That assumption is wrong for the `anthropic` gem through at least release 2.22.0. In those versions the Ruby client reads the profile as a credential and does not renew it at any point. The sign-in in question is the one that the `ant auth login` command creates.